**`mcp_tool_policy_updated` (McpToolPolicyUpdated object)**

The `mcp_tool_policy_updated` activity appears in the Claude API's compliance feed, `GET /v1/compliance/activities`, whenever the permission restriction for an MCP tool was set or cleared. Four fields are always part of the McpToolPolicyUpdated object: `actor`, `mcp_server_id`, `mcp_server_name` and `tool_name`. Optional fields add detail about the change, among them `max_permission` (a string or null), `action` and the `attestations` array, along with `id`, `created_at`, `organization_id` and `organization_uuid`.